**Moving through a long Bedrock session list**

When Managed Agents sessions on Amazon Bedrock span several pages, the beta endpoint `GET /anthropic/v1/sessions` supplies opaque strings prefixed `page_` for moving forward and backward. A client copies one from a response into the `page` query parameter of its following request. The last page is recognizable because the forward cursor is null or absent, and the first page because the backward cursor is null or absent. The forward cursor is named `next_page` and the backward one `prev_page`.

```json
{ "next_page": "page_N", "prev_page": "page_N" }
```